**Where do errors show up when reading a Managed Agents stream in Go?**

*`StreamEvents` doesn't hand me an `err`. How do I loop over it, and how do I know if the stream broke?*

For Claude Managed Agents in the Go SDK (beta namespace), the stream works as an iterator. Advance it with `stream.Next()`, fetch the event with `stream.Current()`, and once the loop has finished, ask `stream.Err()` whether a stream error occurred.

```go
stream := client.Beta.Sessions.Events.StreamEvents(ctx, session.ID, anthropic.BetaSessionEventStreamParams{})
defer stream.Close()

for stream.Next() {
    current := stream.Current()
    fmt.Println(current.ID)
}
if err := stream.Err(); err != nil {
    panic(err)
}
```

The `stream.Err()` check belongs below the loop. Session-level errors are a separate thing: they arrive inside the loop as `anthropic.BetaManagedAgentsSessionErrorEvent` values, like any other event on the stream.